The owner of a small print shop depends on an ordering program that a contractor wrote years ago. He cannot say yet whether it should be upgraded, rewritten or left alone.

The Code Modernization plugin for Claude Code has an entry command for people who need a starting point. He opens a folder for the work and types:

```
/code-modernization:modernize
```

It asks a couple of short questions about what he wants to do, finds the code, shows the road ahead and gives the exact first command. His answers are written once to `INTENT.md`, a file that every later command reads, so nothing is asked twice. Since he is undecided, the option "Understand it first" fits: it delivers the assessment, the map, the business rules and a plan, and no code is rebuilt.